**Q: What docs and API material is the Zoom plugin's iOS Meeting SDK guide based on?**

The Meeting SDK iOS Guide, part of the partner-built Zoom plugin in anthropics/knowledge-work-plugins, reports this in its "Validation Snapshot." On the documentation side, it says its coverage includes setup and get-started pages, the feature tracks for both the default UI and the custom UI, the PKCE/start/join/auth topics, and the FAQ and error-code pages. On the API side, it describes a reference snapshot containing class/protocol maps, file references and member lists. Its stated coverage therefore runs from first setup through authentication, joining and starting meetings, to error codes, alongside the API listings.